A problem-solving habit earns a seat only if it would change the answer given the facts provided, and every seated member grounds its view in the numbers supplied. These two rules come from the Claude marketplace listing for Genius Council, the plugin by Lex from SigmaStudioz that treats ten named problem-solving habits as members of a council weighing a real decision.